Port 8080 shows up in two files of the local stack that the MCP tunnels quickstart builds on Claude Platform, where tunnels are a research preview. In `docker-compose.yaml`, `cloudflared` runs `tunnel --no-autoupdate run --url http://localhost:8080`. In `config/mcp-proxy.yaml`, the proxy declares `listen_addr: ":8080"`. These are separate containers, and the Compose setting on `cloudflared` that attaches it to the proxy's network is `network_mode: "service:mcp-proxy"`.